**Q: Is there an emergency brake for an agent in self-hosted Claude Managed Agents, or must I find the root cause before I can stop it?**

You can stop it first and investigate afterward by pausing the agent on your server. A pause interrupts the sessions that the agent has running, and the server refuses new work for that agent until you unpause it. That fits an agent acting outside its job, such as one that begins deleting files or pushing to other branches while several sessions are live.

A pause has a limit: it can't stop a compromised sandbox, so you might have to stop that sandbox yourself as well. It also has a cost, because it ends the sandboxes of the agent's sessions, and unpausing doesn't restore their processes, logs, or files outside a `/workspace` volume.